An agency account manager handles campaigns for a client with several apps in OneSignal. He wants an agent to show which apps exist and which channels they have, review audience groups and past sends, and set up a new group and a new template.

The OneSignal MCP server, listed in the Claude marketplace, includes tools in each of those areas:

```
create_segment
get_segment
list_segments
create_template
get_template
list_messages
list_apps
get_app_channel_availability
```

Segments, the groupings of an audience, have three tools: `create_segment`, `get_segment`, and `list_segments`. Templates have two, `create_template` and `get_template`. For messages there is `list_messages`, while apps are covered by `list_apps` and `get_app_channel_availability`. He can match each of his tasks to one of these names after selecting "Add to Claude" on the OneSignal listing.